Naming a Claude model involves three concepts: the model ID, the alias and the pinned snapshot. An example of the first is `claude-mythos-5`, the ID that Claude Mythos 5 uses on Claude Models on Google Cloud in both the Google managed and Anthropic managed offerings. For an explanation of how all three concepts work, Claude Platform provides https://platform.claude.com/docs/en/about-claude/models/model-ids-and-versions, the page titled "Model IDs and versioning".